**Getting setup guidance for Pinecone in Claude Code**

When a user needs guidance on setting up the Pinecone vector database integration in Claude Code, or needs to troubleshoot it, assistance is available from within the plugin itself. The Pinecone plugin for Claude Code, listed in the Claude plugin marketplace on claude.com, delivers both setup guidance and troubleshooting through this slash command:

```
/pinecone:help
```